A QA engineer keeps a notebook of the moments when Claude Code pauses longer than usual and wants a way to sort them by cause.

The three layers of a Claude Code request give her a starting point. Prompt caching matches the start of a request exactly, so a change in one layer recomputes everything after it. The common triggers are:

| Layer | Changes when |
| - | - |
| System prompt (core instructions, tool definitions) | The set of loaded tool definitions changes |
| Project context (CLAUDE.md, auto memory, unscoped rules) | A session starts, or after `/clear` or `/compact` |
| Conversation (messages, responses, tool results) | Every turn |

These are common triggers, not a complete list. Two settings outside the table also matter: switching models recomputes the entire request, and on most models so does changing the effort level mid-session.